**Why is the project ID blank on every row?**

*Our team definitely works inside Claude projects, so I expected each usage row to name one. In my Go program, `ClaudeProjectID` is an empty string all the way down. Is the data missing?*

Check your grouping. The Usage and Cost Analytics API leaves `claude_project_id` as `null` on all rows unless the request groups by it, and Go shows that as `""`. Group by that dimension to get project IDs. Reports by project and project tag are in beta (header `analytics-usage-cost-2026-08-24`).

Other languages show the field this way:

* Python: `claude_project_id` is `None`.
* Ruby: `claude_project_id` is `nil`.
* Java: `claudeProjectId` is `Optional.empty()`.
* PHP: `claudeProjectID` is `null`.
* C#: `ClaudeProjectID` is `null`.